**Telling a created file from a modified or deleted one in a Claude Code hook**

A hook script that reacts to a watched file may need to know which file was touched and whether it still exists. Claude Code supplies both answers to FileChanged hooks, alongside the common input fields. A deleted file arrives with `event` set to `"unlink"`, a newly created file with `"add"`, and a modified file with `"change"`. The file's location comes as an absolute path in `file_path`. A command hook receives this JSON on stdin and can extract the two values with `jq`:

```bash
#!/bin/bash
INPUT=$(cat)
FILE=$(echo "$INPUT" | jq -r .file_path)
EVENT=$(echo "$INPUT" | jq -r .event)
```